**Why did this prompt me in Claude Code? I'm in `acceptEdits`, the PowerShell tool is on, and the file is in my project folder.**

```powershell
Set-Content .\notes.txt "It's done"
```

The apostrophe is the cause. `acceptEdits` normally auto-approves `Set-Content` on paths inside your working directory or `additionalDirectories`, but a positional argument containing a quote character prompts anyway. Its quoted and unquoted readings differ, and Claude Code can't statically validate such an argument.

Pass the content through a named parameter such as `-Value` and the prompt goes away:

```powershell
Set-Content .\notes.txt -Value "It's done"
```